**How to set up CRC validation and signature checks for Zoom webhooks**

These steps follow the production Express.js server in `webhook-server.md`, an example in the rest-api skill of the Zoom plugin (partner-built folder, anthropics/knowledge-work-plugins repository).

**Step 1: Load the settings.** Take the secret from the environment, let the port fall back to 3000, and parse JSON bodies. The example also adds middleware that logs each request's timestamp, method and path.

```javascript
const WEBHOOK_SECRET_TOKEN = process.env.ZOOM_WEBHOOK_SECRET;
const PORT = process.env.PORT || 3000;
app.use(express.json());
```

**Step 2: Answer the challenge.** CRC stands for Challenge-Response Check, the request Zoom sends to validate a webhook URL. Read `plainToken` from `req.body.payload`, hash it with HMAC-SHA256 keyed by the secret, and send both values back as JSON with status 200.

```javascript
function handleCRC(req, res) {
  const { plainToken } = req.body.payload;

  const encryptedToken = crypto
    .createHmac('sha256', WEBHOOK_SECRET_TOKEN)
    .update(plainToken)
    .digest('hex');

  res.status(200).json({ plainToken, encryptedToken });
  console.log('CRC validation successful');
}
```

**Step 3: Verify ordinary events.** Read the `x-zm-signature` and `x-zm-request-timestamp` headers, and return false when either one is absent. Otherwise join `v0`, the timestamp and the stringified body with colons, hash that message to hex with the same secret, put `v0=` in front, and compare the result with the signature header.

```javascript
function verifySignature(req) {
  const signature = req.headers['x-zm-signature'];
  const timestamp = req.headers['x-zm-request-timestamp'];

  if (!signature || !timestamp) {
    return false;
  }

  const message = `v0:${timestamp}:${JSON.stringify(req.body)}`;

  const hashForVerify = crypto
    .createHmac('sha256', WEBHOOK_SECRET_TOKEN)
    .update(message)
    .digest('hex');

  const computedSignature = `v0=${hashForVerify}`;

  return signature === computedSignature;
}
```